A score that looks higher than the baseline's may still not differ from it meaningfully, and the Claude API skill's hillclimb report marks such cases visually. The number turns grey and gains a badge reading "within noise". What triggers this is the optional boolean `significant` on a `SplitScore` object in the v2 state, judged against the baseline variant and set to false.